**Q: I assumed the Salesforce plugin for Claude was just a data connection. Does it come with anything ready-made for sellers?**

It comes with quite a lot. The Salesforce in Claude plugin bundles 37 sales skills built by Salesforce, each covering sales work your team can do in Claude. The workflows include renewal prep, QBR decks, pipeline coverage, and meeting follow-up.

The skills ship alongside the Salesforce and Slack connectors and a setup skill that personalizes them to each user's role and book of business. Salesforce in Claude is in beta on all paid Claude plans, for organizations that Salesforce approves through its beta sign-up, and it currently works in chat and Claude Cowork (web and desktop).